**Q: Our automation-mode Claude workflow dies with "403 Resource not accessible by integration", while the one that answers @claude comments runs fine. What's the root cause, and why only one of them?**

A: In the Claude Code GitHub Action (anthropics/claude-code-action), this error appears when the action tries to fetch the authenticated user's information using a GitHub App installation token. Such tokens have limited access and cannot reach the `/user` endpoint, so the request fails with a 403.

The split you see matches the usual pattern. The problem typically affects only agent/automation mode workflows. Interactive workflows, the ones driven by @claude mentions, don't run into it because they use the comment author's information. The action's `bot_id` and `bot_name` inputs exist to avoid that API lookup.